**Parsing a 200 from the legacy Claude Enterprise cost report**

A parser for this Claude API report needs to find the cost buckets, the data's freshness, the paging state and the owning organization. The buckets are in `data`, freshness is in `data_refreshed_at`, paging uses `has_more` with `next_page`, and the owner is `organization_id`. Those five keys make up the top level of the JSON object that `GET /v1/organizations/analytics/cost_report` (Get Cost Over Time) returns with status 200. Access takes a Claude Enterprise plan and the `read:analytics` scope. The endpoint is legacy, and `GET /v1/organizations/analytics/cost` is recommended for anything new.